**Shift+Enter in Claude Code: terminals that need no setup**

Shift+Enter inserts a newline in the Claude Code CLI prompt, with no setup, in Ghostty, Kitty, iTerm2, WezTerm, Warp, and Windows Terminal 1.25 or later. The version condition matters for Windows Terminal, because releases before 1.25 don't offer the shortcut. One exception applies to these terminals too: when Claude Code runs inside tmux, Shift+Enter also requires tmux configuration.